# Code Review: Whole-Report Prompt in a Claude API Application

**Change under review:** a feature that answers questions about a financial report by sending this prompt to Claude.

```
Answer the user's question about the financial document.

<user_question>
{user_question}
</user_question>

<financial_document>
{financial_document}
</financial_document>
```

**What it does.** All of the report's text is extracted and inserted at `{financial_document}`, next to the user's question in the `<user_question>` tags. This is the most straightforward way to give Claude a document.

**Concerns.** With a large report, the approach runs into four limitations:

1. Prompt length has a hard limit, and the report might exceed it.
2. Claude becomes less effective when prompts are very long.
3. A larger prompt costs more to process.
4. A larger prompt also takes longer to process.

**Suggested alternative.** Consider Retrieval Augmented Generation (RAG), which splits the work into two stages. In the first stage, preprocessing, the report is broken into smaller pieces of text called chunks, such as Strategy Outlook, Balance Sheet and Auditor's Report. The second stage runs when a user asks something: the application finds the chunks most relevant to that question and puts only those in the prompt, in place of the full report.

**Expected gains.** Claude can concentrate on the most relevant content instead of hundreds of pages. The prompts shrink, so they cost less and run faster. RAG also scales up to very large documents and works across multiple documents, which matters if the feature later has to cover more than one report.